Two people share the mail at a small veterinary practice. The office manager has already answered a pet owner's question, and the practice owner wants to be sure a second reply doesn't get written below it. The inbox-manager skill in Anthropic's Small Business plugin has a rule for a thread where someone else at the business already replied: it tells Claude to leave the thread alone and note it. The skill's triage rules give two reasons. Replying underneath a colleague looks disorganized, and it undercuts the person who handled the matter. At the practice, the office manager's answer stands, and the owner gets a note that the thread has been answered.